**Code review: steering a tool runner conversation in the Anthropic Ruby SDK**

The submitted code uses the beta tool runner, which executes tool calls and continues the conversation on its own. `Calculator` is the project's `Anthropic::BaseTool` subclass.

```ruby
history = [{role: "user", content: "What's 15 * 7?"}]

runner = client.beta.messages.tool_runner(
  model: "claude-sonnet-5-6",
  max_tokens: 1024,
  messages: history,
  tools: [Calculator.new]
)

runner.each_message { |message| puts message.content }
puts history.length
```

**Comment 1: the last line reads the wrong array.** The author expects `history` to have grown during the run. It has not, because the runner copies the `messages` array it is created with, and it does the same with one assigned through `runner.params = …`. The caller's array stays as it was. The conversation so far, with tool calls and their results, is in `runner.params[:messages]`:

```ruby
puts runner.params[:messages].length
```

**Comment 2: the planned wording correction.** The author wants to nudge Claude's phrasing mid-run and proposed rewriting `system_`. This runner uses the default mode, in which the conversation is kept in a message thread, and there neither `system_` nor `tools` can change during a run. Changing them requires `thread: false`, which makes the runner send the entire history with each request.

A nudge of this kind does not need a new system prompt. `#feed_messages` injects the caller's own messages into the conversation to guide it, and it can be called inside the `#each_message` block:

```ruby
runner.each_message do |message|
  if message.content.grep(Anthropic::Models::Beta::BetaTextBlock).any? { |block| block.text.include?("let me") }
    runner.feed_messages({role: :user, content: "Say 'allow me' instead"})
  end
end
```